The `updated_at` timestamp makes a poor change detector for enforcement on Claude Platform user profiles. When Anthropic changes `enforcement_status` or `enforcement_actions` on an end customer's profile, the timestamp doesn't reliably move, so a restriction or ban can open or end unnoticed by code that watches it. List your user profiles at regular intervals instead, and compare both enforcement fields with the values from your previous pass.